**Q: A live eval run gave the right answer, but my agent got there through a tool the case didn't expect. Should I update the case to the new tool?**

Widen the case instead. The commerce-evals skill in the commerce-builder plugin (anthropics/commerce-agents) says that when a live run takes an unexpected route and the answer was right, you widen the case to the acceptable set and do not re-pin it to the route observed. `calls_one_of` names that set.

A route assertion (`skill_loaded`, one named component, or `never_calls` on a presentation tool) belongs only where the route is the behavior. The skill names two such situations: the read a figure or a term must come from, in any round, and a write that must never happen.